Tokens for an outside service end up bound to a Model Context Protocol (MCP) user identity through a short sequence in the 2026-07-28 specification's non-normative example of third-party authorization via URL mode elicitation. The MCP server trades an authorization code for OAuth tokens and then attaches them to that identity. Ahead of the trade, it checks that the page the browser loaded is its own. The third-party authorization server sends the browser to that page once the user has agreed to scoped access, and the page's address is the MCP server's `redirect_uri`.